Artifacts, the outputs Claude builds in a window beside the conversation, exist on every Claude plan, including Free. A user can ask for a dashboard of the team's numbers, a tracker to update each week, a flowchart of an onboarding process, an interactive page or working code, and Claude builds it right in the conversation. None of these requires Claude Design, Claude Slides or Claude Docs, the dedicated paid-plan experiences for designs, decks and living documents.